`slack_workspaces.update` changes a Slack workspace's Claude Tag settings through the Claude Tag API (beta, Claude Enterprise only). It takes the workspace's `slws_` ID, which List Slack Workspaces returns. This Python request sets the guest policy to `restrict`, so Claude doesn't answer while a guest is in a channel:

```python
client = anthropic.Anthropic()

workspace = client.beta.organization.claude_tag.slack_workspaces.update(
    "slws_011CZkZnWa7xPc3uJfZe5LgT",
    settings={"guest_policy": {"type": "restrict"}},
)

print(workspace.settings.guest_policy)
```